Every Friday, engineering manager Daniel fills in a spreadsheet by hand: how much his team's refactoring agent cost, how often it ran, and how much code it touched. The agent is built on the Claude Agent SDK, and he wants these totals to arrive in the team's monitoring backend on their own.

OpenTelemetry metrics are the signal that fits. They contain counters for tokens, cost, sessions, lines of code, and tool decisions. The variable that enables them is `OTEL_METRICS_EXPORTER`, set to `otlp` (the OpenTelemetry Protocol) alongside the general switch `CLAUDE_CODE_ENABLE_TELEMETRY=1`.

```bash
export CLAUDE_CODE_ENABLE_TELEMETRY=1
export OTEL_METRICS_EXPORTER=otlp
export OTEL_EXPORTER_OTLP_PROTOCOL=http/protobuf
export OTEL_EXPORTER_OTLP_ENDPOINT=https://collector.example.com:4318
```

Daniel can leave out `CLAUDE_CODE_ENHANCED_TELEMETRY_BETA`. That variable is required for traces, which are in beta, and metrics do not need it.